A travel-booking agent has grown over a year and touches many parts of the Claude API. Its developer now wants fare searches that take minutes to stop blocking the conversation, and asks which existing pieces need review first.

Async tools on the Messages API fit the goal on Claude Opus 4.8 and newer models. The application answers the custom fare-search call with a `tool_result` marked `status: "running"` and sends the fares once they're ready. Five features have limits when used together with async tools:

- the `thread` field
- server tools
- the MCP connector
- programmatic tool calling
- server-side fallback

Having limits differs from being unavailable, which is the case for batch processing and compaction on demand. One limit is that calls to server tools, calls to MCP connector tools and calls made by Claude's code can't themselves be async. The developer should check each of the five that the agent uses before building.